# Worked example: tracing an MCP subscription message by message

This trace follows a Model Context Protocol (MCP) client, under specification version 2026-07-28, as it subscribes to tool-list changes and to updates of one file.

**Message 1, client to server.** The client sends `subscriptions/listen`, the request that opens a notification stream:

```json
{"jsonrpc": "2.0", "id": 1, "method": "subscriptions/listen", "params": {"_meta": {"io.modelcontextprotocol/protocolVersion": "2026-07-28", "io.modelcontextprotocol/clientInfo": {"name": "ExampleClient", "version": "1.0.0"}, "io.modelcontextprotocol/clientCapabilities": {}}, "notifications": {"toolsListChanged": true, "resourceSubscriptions": ["file:///project/config.json"]}}}
```

**Message 2, server to client.** The first message on the subscription MUST be the acknowledgment, and no notification for this subscription may precede it:

```json
{"jsonrpc": "2.0", "method": "notifications/subscriptions/acknowledged", "params": {"_meta": {"io.modelcontextprotocol/subscriptionId": 1}, "notifications": {"toolsListChanged": true, "resourceSubscriptions": ["file:///project/config.json"]}}}
```

On stdio, every subscription shares one channel, so "first" is measured per subscription ID. Messages that belong to other subscriptions MAY arrive ahead of this one.

The acknowledged `notifications` object lists what the server agreed to honor. Here it equals the request, so both event types are active. A server without support for one of them would have left that type out, which is why the client SHOULD compare the two filters and cope gracefully with anything missing.

**Message 3, server to client.** The file changes:

```json
{"jsonrpc": "2.0", "method": "notifications/resources/updated", "params": {"_meta": {"io.modelcontextprotocol/subscriptionId": 1}, "uri": "file:///project/config.json"}}
```

The number `1` links all three messages. It began as the JSON-RPC `id` of the request and reappears in `_meta` under `io.modelcontextprotocol/subscriptionId` on every notification that the stream delivers. A client on stdio MUST read this field to decide which subscription a notification came from.